Priya, an HR coordinator at a logistics firm, spent a chat with Claude refining a first-week plan for a new dispatcher until it came out right. Her habit was to paste her prompts into a notes file and dig them out whenever the next person joined.

A skill replaces the notes file. In Claude, a skill is a saved set of instructions for one task. Priya creates one without leaving the conversation that worked: in that same chat, she sends a message opening with "Turn this request into a skill called first-week-plan," and then describes what the skill should ask for, which files it should use, and what it should produce. She saves the skill when Claude finishes. If skills are off for her, she keeps her first message and reuses it instead.